# Chart Generation in the initiating-coverage Skill

Anthropic's GitHub repository anthropics/financial-services contains an equity-research vertical plugin, and one of that plugin's skills is called initiating-coverage. The skill builds a research report through a series of numbered tasks. Task 4, Chart Generation, is where the report's visuals are made. Its purpose is to generate 25-35 professional financial charts, delivered as PNG/JPG files at 300 DPI.

The range comes from two groups of charts: 25 are required and 10 more are optional. Coverage is meant to be comprehensive because of what happens next. Task 5, Report Assembly, embeds all of the charts created throughout the report, and that report requires dense visual content of 1 chart every 200-300 words.

Chart generation draws on earlier work and has four required inputs. The company research document from Task 1 is needed for 9 charts. The financial model from Task 2, with all 6 tabs, is needed for 8. The valuation tabs that Task 3 adds to the model are needed for 6, and access to external market data is needed for the remaining 2.

These dependencies explain the strictest rule in the Task 4 instructions. Claude is told not to start unless Tasks 1, 2 and 3 are complete, since beginning without their outputs results in incomplete charts. When any of the three is unfinished, the instruction is to stop immediately and inform the user which tasks need to be completed first. Two workarounds are ruled out in one sentence: "Do not attempt to create placeholder charts or skip charts due to missing data."